On his first day with Claude Code, bootcamp graduate Arjun sees it pause before running the tests and show a small menu. This is a permission prompt: it displays what Claude is about to do and then lists his choices. In Manual mode, a Bash prompt for `npm test` offers four options:

- Yes
- Yes, and don't ask again for: npm test *
- Yes, and switch to auto mode
- No

Arjun should not expect this exact menu every time. The option to switch to auto mode, where a classifier reviews actions instead of him, appears only on some prompts. Certain prompts offer just a one-time approval with no way to save it from the prompt, as with commands such as `watch` or `find -delete`.